The Chargebee plugin for Claude includes four tools whose names start with `customer_lookup`:

```
customer_lookup-retrieve_customer_tool
customer_lookup-fetch_customers_via_email_tool
customer_lookup-fetch_customers_via_company_tool
customer_lookup-list_customers_tool
```

Going by their names, the first retrieves a customer and the last lists customers. The middle two fetch customers, one via email and the other via company. All four appear in the plugin's tool list in the Claude marketplace.